**Q: My streaming request to the Claude API came back with an `overloaded_error` event. Which HTTP status is that supposed to be?**

It corresponds to 529. When you stream a response from the Claude API, an overload is reported as an `overloaded_error` event within the stream. In a non-streaming context, the same condition would normally correspond to HTTP status code 529. If your application makes both streaming and non-streaming calls, you can treat the `overloaded_error` event and the 529 status as the same problem.

This mapping comes from a reference answer in the evaluation set of Anthropic's Claude Cookbook guide to retrieval augmented generation (RAG), published July 2, 2024, so it describes the Claude API as of that date.